**I always put my entire history into the Claude compaction request, so I can't have any leftover turns to protect, right?**

That depends on whether the conversation continues while the summary is written. Turns that follow a compaction block are called kept turns, and they come from two places. With compaction that keeps recent turns, they're the recent turns you left out of the compaction request. With background compaction, they're the turns that arrived while the Claude API was still writing the summary. If you compact in the background and the user keeps chatting, you have kept turns even though you sent everything you had at the time. When those turns carry thinking blocks that you return to a preserved-thinking model such as `claude-opus-5-5`, the validity conditions for kept thinking apply. The feature is in beta (`compact-2026-09-04`).